Hana's platform team already sends all model traffic from Claude Desktop on third-party (3P) through a LiteLLM proxy server. To give employees web results, she started writing a script that hands a search vendor's key to each of four hundred laptops, and she would rather keep that key in one place.

Gateway-side search fits a custom gateway that an organization already runs. When the inference gateway executes the search itself, the search key stays server-side and never reaches end-user devices.

The setup lives in the gateway's configuration. On LiteLLM proxy server, Hana enables `websearch_interception` in `callbacks` and configures a search backend in the proxy. The gateway then intercepts the model's `web_search_20250305` request, runs the search, and returns the results to Claude Desktop. She leaves the built-in `websearch` server unconfigured, because once it's configured the app routes search calls to it instead.